**Why srt refuses parent directories of excluded paths on Windows**

Grants inherit, so granting a parent directory would pass access to an excluded store that is later re-created under it. For that reason Anthropic Sandbox Runtime on Windows (alpha) turns down a session's request for any path above a profile exclusion, and for the excluded path itself. Paths inside an exclusion are treated by kind: within a protected path they are refused, while within the temporary directory they are allowed. These rules make up srt's check against the exclusions recorded with the user-profile read grant.